**Q: How picky is Claude's Workload Identity Federation about issuer and audience? My token's issuer includes a port number that I left off when registering.**

Picky enough to reject that token. The JWT's `iss` claim must equal the registered `issuer_url` byte for byte, including scheme, port and any trailing slash, and one mismatched character fails verification. Register the value precisely as it appears in your tokens.

Audience matching is exact too. The `aud` claim must contain the federation rule's `audience` value as an exact match. When `aud` is an array, one of its elements has to match exactly. A failure on either check returns the same `401` `Authentication failed`, with the reason shown in the Claude Console's authentication history.